**Decision guide: tool, resource or prompt for a new MCP server feature**

A developer adding a feature to a Model Context Protocol (MCP) server has three core primitives to pick from. Tools are controlled by the model, resources by the application code, and prompts by the user. The three questions below are high-level guidelines, to be applied to the specific use case.

**Does Claude need a new capability?** Use a tool. A tool is a function that Claude can call, and it is the right primitive for an ability that Claude should be able to use autonomously.

**Does the app need data for its UI or for context?** Use a resource, which is data that the application code fetches. Two cases show the pattern:

- The app fetches data to fill in the autocomplete options in its interface.
- The app retrieves content and uses it to augment a prompt with additional context.

**Do users need a predefined workflow?** Use a prompt. An MCP prompt is a workflow set up ahead of time, and it is ideal when people should be able to trigger that workflow on demand.

Some sample requests, sorted with these questions:

| Feature request | Who makes the decision | Primitive |
|---|---|---|
| Let Claude run a calculation when a task calls for one | Claude | Tool |
| Suggest options as the user types | Application code | Resource |
| Add a document's content to the conversation as context | Application code | Resource |
| Offer a ready-made workflow that users start when they want it | The user | Prompt |

When a request is hard to sort, the middle column is the one to fill in first, since each primitive corresponds to one controller.